Argument names and argument descriptions, not only a tool's name and description, are searched when Claude looks for a tool in a large catalog. A `search_files` tool that takes `query` and `file_types` arguments has those two argument names covered by the search, along with its own name and descriptive text. This four-field lookup across tool names, tool descriptions, argument names and argument descriptions is how the Claude API's tool search tool examines a catalog on Claude 4.5 and later models.